A command-line travel helper written in Ruby should answer a question that takes several function calls and print only what Claude says in words. Its author has two tool classes ready and no wish to manage the conversation history. The Anthropic Ruby SDK's beta tool runner handles that cycle, running tools and returning results to Claude.

It is created with `client.beta.messages.tool_runner`. The `tools` array takes instances, so each class is followed by `.new`. Here `GetWeather` and `CalculateSum` are `Anthropic::BaseTool` subclasses, and the model is Claude Opus 5.6.

```ruby
client = Anthropic::Client.new

runner = client.beta.messages.tool_runner(
  model: Anthropic::Model::CLAUDE_OPUS_5_6,
  max_tokens: 1024,
  tools: [GetWeather.new, CalculateSum.new],
  messages: [
    {role: "user", content: "What's the weather like in Paris? Also, what's 15 + 27?"}
  ]
)

runner.each_message do |message|
  message.content.each do |block|
    puts block.text if block.is_a?(Anthropic::Beta::BetaTextBlock)
  end
end
```

`each_message` yields Claude's messages, and the `is_a?(Anthropic::Beta::BetaTextBlock)` check picks out the text blocks.